**`auto` and `bypassPermissions` modes and Claude-written mods**

In the `auto` and `bypassPermissions` permission modes, Claude Code can enable hot reloading without asking you. A mod that Claude writes (a plugin whose functions Claude Code calls on events) then loads when the turn ends. The `default` and `acceptEdits` modes ask first, provided you start a new session in one of them or switch to one before requesting that session's first mod. Mods need Claude Code v2.1.287 or later.